**Verifying the skills an MCP server returns**

Checking the skills that come back from a Model Context Protocol server, for example as a CI gate, is done in the MCP Inspector CLI client by adding `--verify`. The option works on either of two requests. Listing skills has no required flags and uses `--method skills/list`. Fetching by URI makes `--uri` mandatory and uses `--method skills/get`.